After years of running open-source Apache Flink on his own servers, Dmitri has moved to a team that uses Confluent Cloud. He has to write and fix streaming SQL queries there, and he worries about slipping into syntax that belongs to the version he learned first.

The skill that addresses this is `confluent-cloud-flink-sql`, part of the Streaming Skills Plugin in the Claude plugin marketplace. Its listing says that it writes and debugs Flink SQL that runs on Confluent Cloud, "enforcing the CC-vs-Apache-Flink (OSS) dialect boundary." In that phrase CC stands for Confluent Cloud and OSS refers to the open-source project, so the boundary it enforces is the one Dmitri is concerned about.

One of the listed use cases is when the working directory is a Confluent Cloud Flink workspace, which applies when Dmitri is working inside his team's workspace.